**Telling a recorder failure from a connection failure in Claude Code dictation**

Claude Code voice dictation records audio and streams it to Anthropic's servers for transcription, and a failure in either step can halt a tap-mode recording. If the recording program, for example `arecord` or SoX, quits or fails to launch, the footer reports `dictation stopped: lost the microphone`. If the link to the transcription service closes, or fails and cannot be reopened, the footer reports `dictation stopped: lost the connection`.